**Sometimes a tool call in my async tools session just hangs forever. My worker fires on idle events, with a webhook as backup. What am I missing?**

Neither trigger is dependable once async tools are on. In Claude Managed Agents (beta), async tools let the agent continue working while calls are open, and that other work keeps the session `running`. A `session.status_idle` event or a webhook for a given call might therefore never come, and your worker never picks the call up.

Keep an event stream open and act on each tool call's own event, such as `agent.custom_tool_use`. Guard against repeats as well: when an idle event does arrive, it can list a call that you already started. Run each call only once.